**I'm searching my PDF for the `text` of a cited block from Claude and finding nothing. Isn't that supposed to be a quote?**

You're matching on the wrong field. In a Claude API response with citations enabled, a block's `text` is Claude's own phrasing of the claim, which need not match your document word for word. The exact passage from the document lives in `cited_text`, inside each entry of that block's `citations` list. Show `text` as the answer, and use `cited_text` for verification or for displaying the quotation.

```json
{
  "type": "text",
  "text": "water is essential",
  "citations": [
    {
      "type": "page_location",
      "cited_text": "Water is essential for life.",
      "document_index": 1,
      "document_title": "PDF Document",
      "start_page_number": 5,
      "end_page_number": 6
    }
  ]
}
```